Link in Claude Duet, the beta feature that lets Claude Duet pay for approved purchases with Stripe's digital wallet, is available on three plans: Pro, Max, and Ultra. Availability is in the US, and the user needs a US payment method. These conditions were stated when the feature was announced on October 21, 2026.